The Claude's connectors tab in Claude Tag gives a service's first credential wide reach. When the first credential for a service such as Datadog is added from this tab, it is on in every workspace and channel as soon as it is saved. An admin who wants the connector to apply in fewer places should look into where a new connector applies before clicking Connect, the button that saves it.